Three fast tests can be run on a Zoom Contact Center iOS integration before deep debugging. One runs the start/end flow a single time end-to-end on the target channel. Another looks at whether the APIs for engagement context and status give back valid values, and the last watches that switch and end events trigger listener callbacks with no stale state. The Zoom plugin's Contact Center iOS 5-Minute Preflight Runbook, in anthropics/knowledge-work-plugins, groups them under "Quick Probes".